# Lab: break a mixed tool turn on purpose, then repair it

**Setup.** Using the Anthropic Python SDK and `claude-opus-5-6`, obtain a Claude API `response` in which Claude directly called `web_fetch` (a server tool, run by the API) together with a client tool that your code runs. Keep the request's `tools` and `messages`, and put your `tool_result` blocks in `tool_results`.

**Part 1: the failure.** Continue the turn with a text block appended:

```python
{"role": "user", "content": [*tool_results, {"type": "text", "text": "Keep it short."}]}
```

Expect a 400 `invalid_request_error` reading "`web_fetch` tool use with id `srvtoolu_...` was found without a corresponding `web_fetch_tool_result` block". The text signaled that the assistant turn had ended while the fetch was still deferred, leaving that call unresolved.

**Part 2: the repair.** Drop the text and keep the same `tools`:

```python
if response.stop_reason == "tool_use" and tool_results:
    continuation = client.messages.create(
        model="claude-opus-5-6",
        max_tokens=4096,
        tools=tools,
        messages=[
            *messages,
            {"role": "assistant", "content": response.content},
            {"role": "user", "content": tool_results},
        ],
    )
```

For a plain-text page, the continuation should include a block of this shape:

```json
{
  "type": "web_fetch_tool_result",
  "tool_use_id": "srvtoolu_01HxbWnMRmbWyMfUtJKC45rA",
  "content": {
    "type": "web_fetch_result",
    "url": "https://example.com/article",
    "content": {
      "type": "document",
      "source": {
        "type": "text",
        "media_type": "text/plain",
        "data": "Full text content of the article..."
      }
    }
  }
}
```

Locate the `url` one level down and the page text under `content.content.source.data`.

**Part 3: deliver the instruction.** "Keep it short." still has a place. After the turn has completed, append the continuation as an `assistant` message and send the sentence as its own user message. The message that answers client tools is reserved for `tool_result` blocks.